A scheduled task may act in a connected app without asking for approval beforehand. That is a known exception in Claude Duet, the proactive agent in research preview, which is otherwise designed to check in before important steps like a purchase or an outgoing email. Scheduled tasks are only one example of when it may not ask, so anyone who wants to restrict what Claude Duet can do can switch off a connector's tools in the connector settings.